Which credential goes to which server is settled by URL in Claude Managed Agents (beta). An agent lists its Model Context Protocol (MCP) servers in `mcp_servers`, each with a `url`, and the session brings vaults, meaning collections of stored credentials. A `static_bearer` or `mcp_oauth` credential is used only when it refers to the same server as that declared `url` (Amazon Bedrock differs, with AgentCore Gateways in place of server URLs). The credential field that has to line up is `mcp_server_url`, spelled `mcpServerUrl` in Java, `mcpServerURL` in PHP, `McpServerUrl` in C# and `MCPServerURL` in Go.